**Token refresh under Workload Identity Federation on Kubernetes**

Workload Identity Federation lets a Kubernetes pod trade its projected service account token, a JWT signed by the cluster, for a Claude API access token. The Anthropic SDK manages this once the pod's environment has `ANTHROPIC_IDENTITY_TOKEN_FILE`, `ANTHROPIC_FEDERATION_RULE_ID`, `ANTHROPIC_ORGANIZATION_ID`, `ANTHROPIC_SERVICE_ACCOUNT_ID` and `ANTHROPIC_WORKSPACE_ID`. For every exchange, the SDK reads the projected token from disk. It also refreshes the Anthropic access token automatically, so the application needs no refresh logic of its own.